Every night, a scheduled job on Elias's computer summarized sales and posted the result through a connected app. One morning after an update, the post hadn't gone out.

His company has a third-party (3P) deployment of Claude Desktop, which uses its own model provider, and its policy sets the posting tool to `ask`. Version v5.11492.0 (2026-11-12) changed connectors that the app itself connects to: in Auto and bypass modes, a tool set to `ask` began showing the approval prompt whether the policy names the connector by name or by URL. In an unattended scheduled run, such a tool does not run unless a person approves it.

Elias's job runs while nobody is at the desk, so the post needs his approval. He can plan to be there for the prompt, or raise the `ask` setting with his administrator.